Anthropic's `browser-use-demo` quickstart, a Playwright-based browser automation demo for Claude in the `claude-quickstarts` repository, sets its display resolution to 1920x1080, a 16:9 aspect ratio. The README gives the reason as optimal coordinate accuracy. Further options and details about coordinate scaling are in `.env.example`, the same file that is copied to `.env` during setup.